Oskar, a platform engineer, prefers editing configuration files to running setup commands. He wants Claude Code connected to Linear, his team's project tracker, and asks what to write in a file to get there.

The Claude Code ROI guide (anthropics/claude-code-monitoring-guide) offers this as an alternative to the `claude mcp add` command. The Linear connection is an MCP server, and it can be configured directly in the `.claude.json` file under the `mcpServers` key:

```json
{
  "mcpServers": {
    "linear": {
      "type": "stdio", 
      "command": "npx",
      "args": ["-y", "mcp-remote", "https://mcp.linear.app/sse"]
    }
  }
}
```

The entry is named `"linear"`. Its `"type"` is `"stdio"`, its `"command"` is `"npx"`, and its `"args"` are `-y`, `mcp-remote` and the URL `https://mcp.linear.app/sse`. These match the command and arguments in the guide's CLI version, which ends with `npx -y mcp-remote https://mcp.linear.app/sse`.